Claude can work from a running application and not just its code: in the Claude desktop app's Code tab it is able to look at the live app, test its endpoints, read the logs, and keep iterating based on what it observes. This preview begins when you run your dev server inside Claude Code Desktop. The app then appears in the Browser pane, which is also capable of opening external sites.